Lucas wants a top-ten list of his retail company's busiest Claude projects. He tried `order_by=message_count` and got a 400. Then he added `order=desc` to a per-member request and got another.

On the Claude API's beta Get Chat Project Usage endpoint, `GET /v1/organizations/analytics/apps/chat/projects` (Claude Enterprise plan, `read:analytics` key), `order_by` supports only `project_id`, which is also the default, and any other value returns 400. The `order` parameter takes `asc` or `desc` and defaults to `asc` for that column. There is a second restriction: sending `order_by`, or `order` without `order_by`, returns 400 when the request also has `group_by[]` or a filter on `rbac_group_id` or `user_id`. For his ranking, Lucas should drop both sort parameters, fetch all the pages, and sort the rows by `message_count` in his own code.